**Error code `workspace_member_limit_exceeded`**

`workspace_member_limit_exceeded` is an error code that the Claude API's Update Workspace Member endpoint can return. It comes with HTTP status 400 and appears in the response body as the value of `error.details.error_code`. The endpoint in question, `POST /v1/organizations/workspaces/{workspace_id}/members/{user_id}`, sets a new workspace role for a user and can return general HTTP errors as well.